**Setting allowed domains for cloud environments from admin settings**

Admins of Claude Code on the web who wanted to define allowed domains for a cloud environment could do so from admin settings after the September 14, 2026 release, version 2.1.271. The allowed-domains list they found there matched the one in the environment dialog on claude.ai/code. It appeared in the Cloud environments editor under a new option called Custom network access.